**How to open a matter workspace in the litigation-legal plugin**

The litigation-legal plugin in Anthropic's claude-for-legal GitHub repository includes a `matter-workspace` skill that keeps each client's or engagement's context in its own folder. Workspaces are off by default and turn on for private-practice users at cold-start, or through an edit to the practice-level CLAUDE.md, the plugin's practice profile. These steps assume they are enabled.

1. **Run the command with a slug.** A slug is a lowercase, hyphenated folder name:

```
/litigation-legal:matter-workspace new acme-msa-2026
```

The skill's first instruction to Claude is to check that the name is unused in both `matters/<slug>/` and `matters/_archived/<slug>/`. If the name is taken, you are asked to pick another.

2. **Answer the intake interview.** It has seven items:
   - the client, meaning the party you represent, or the internal business unit if you are in-house
   - the counterparty, of which there may be several
   - the matter type
   - the confidentiality level
   - key facts, in 2–5 sentences
   - overrides to the practice playbook that are specific to this matter
   - slugs of related matters

3. **Choose a matter type.** Claude is told to read the plugin's practice profile for typical categories. For litigation-legal these are contract dispute, employment, IP, regulatory / investigation, product liability, class action and other.

4. **Review the files.** Intake produces `matters/<slug>/matter.md` from the skill's template, a `history.md` holding one "Opened" entry, and an empty `notes.md`.

5. **Decide whether to switch.** Creating a matter does not make it active. The skill forbids an automatic switch and has Claude ask whether you want to run `/litigation-legal:matter-workspace switch <slug>` now.